Omar builds a chat notification for his consultancy that should read "Dana's budget request was approved by Raj." He had planned a second lookup to turn IDs into names.

The response of the Claude API's Approve Spend Limit Increase Request endpoint (beta) already describes people. `actor` is who submitted the request and `resolved_by` is who approved or denied it. When either is a user, the object has this shape:

```json
{
  "deleted": true,
  "email_address": "email_address",
  "name": "name",
  "type": "user_actor",
  "user_id": "user_01WxYzAbCdEfGhJkMnPqRsTu"
}
```

Omar checks that `type` is `"user_actor"` before reading `name`, because `resolved_by` can instead be a scoped Admin API key acting for the organization, or `null`. For a user, `name` and `email_address` are null when the underlying account is unavailable or deleted, and `deleted` is true only for deleted accounts. In those cases his message falls back to `user_id`.